# How to Publish an MCP Server Card

An MCP Server Card is a standardized, self-contained metadata document that describes a Model Context Protocol (MCP) server. Publishing one lets clients automatically discover your available transports, protocol versions and connection guidance without establishing a connection. The format was introduced by SEP-2127, a proposal created on 2026-01-21 that reached Final status.

1. **Get the format from the extension repository.** SEP-2127 charters the Server Card extension and names its Working Group and maintainers, but it does not contain the wire format. The schema and field definitions are maintained in the `modelcontextprotocol/experimental-ext-server-card` repository on GitHub.

2. **Read the discovery mechanics and the security analysis.** Both are kept in the same repository. It specifies the canonical discovery path for Server Cards and how they relate to the AI Catalog, a protocol-agnostic mechanism for identifying AI artifacts.

3. **Choose a location.** Any unreserved URI can host the card. The recommended location, which is reserved for this use, is `<streamable-http-url>/server-card`. With a placeholder endpoint, the pattern looks like this:

```
Streamable HTTP URL:  https://example.com/mcp
Server Card:          https://example.com/mcp/server-card
```

4. **Make the card findable from a domain.** An AI Catalog entry can link to the card or embed it. The catalog and the card do not have to be hosted or maintained together. Server Cards can evolve independently of the AI Catalog, provided that catalog entries can identify cards hosted and maintained elsewhere.